A client that processes tool-use events from Claude Managed Agents should keep working when it meets an unfamiliar value in the permission details. A parser that fails on any policy name besides `always_allow`, `always_ask` or `auto`, or on any reason besides `high_risk` or `indeterminate`, is too strict. The two fields that need this tolerance are `evaluation.type`, which holds the policy, and `reason_code`, which holds the reason.